# Troubleshooting: failed starts and ignored configuration in the Claude Agent SDK for TypeScript

**The session ends during startup.** Read `startup_failure_reason`. These values were added in versions 0.3.331 and 0.3.334:

| Value | Version | Cause |
|---|---|---|
| `sideload_flags_disabled` | 0.3.331 | Managed `disableSideloadFlags` refused the start over a flag or launch option. |
| `resume_target_not_found` | 0.3.334 | `--resume` found no conversation to load. |
| `consumer_terms_review_in_terminal` | 0.3.334 | The updated Consumer Terms wait for an answer. |
| `consumer_terms_accept_on_web` | 0.3.334 | The updated Consumer Terms wait for an answer. |

**`query()` fails with an error after you pass `settings` as a string.** Check that the string is valid JSON. Version 0.3.330 changed `query()` to fail when `settings` is a JSON string that doesn't parse.

**The session runs, but your settings do nothing.** Look for a `system/informational` warning tagged `settings_not_in_effect`. Added in 0.3.330, it appears when `settings`, or a user, project or local settings file, fails validation and is not in effect.

**Hooks from managed settings never fire.** A different `system/informational` warning covers this. Version 0.3.329 added the tag `managed_hooks_not_loaded` for hooks in managed settings that fail to load.

**On macOS, a login problem shows `invalid_request` and no status code.** The Keychain may have been unable to save a refreshed login. Before 0.3.329 this case reported `error` as `authentication_failed` with an `api_error_status` of 401. That version changed the pair to `invalid_request` and `null`, so error handling keyed on 401 needs updating.